Agents, environments, sessions and vaults in Managed Agents (beta) are all made with `create` in Python and TypeScript (`New` in Go), so guessing `sessions.resources.create` is an easy mistake. Session resources break the pattern. Putting a resource on a session is done with `add`, and Go developers write `Add` where they might have expected `New`.

```
client.beta.sessions.create          # makes a session
client.beta.sessions.resources.add   # attaches a resource to a session
```